`str_replace_based_edit_tool` and `bash` are the fixed `name` values of two Anthropic-defined, client-side tools in the Claude API. Each name belongs with one `type`. The name `bash` pairs with `bash_20250124`, the tool for shell commands. The name `str_replace_based_edit_tool` pairs with `text_editor_20250728`, the tool for viewing and editing files. Client-side means that the developer's own code carries out what Claude requests.

```json
{"type": "bash_20250124", "name": "bash"}
```

```json
{"type": "text_editor_20250728", "name": "str_replace_based_edit_tool"}
```